Tomás maintains a data pipeline that drops many kinds of JSON records into one queue. His worker currently guesses what each record is by checking which keys it contains, and the guessing keeps breaking.

For records from the Claude API's List Connector Request Requesters endpoint, no guessing is needed. Every entry in the `data` array returned by `GET /v1/organizations/connector_requests/{directory_connector_id}/requesters` carries an object type that is always the same:

```json
"type": "connector_request_requester"
```

He routes on that top-level `type` of the entry. It is distinct from the `type` nested inside `actor`, which reads `user_actor` and describes the member who asked.

This endpoint is part of the beta Connectors API and requires `anthropic-beta: ce-connectors-2026-09-16`; without that header it returns `404`. Only Claude Enterprise organizations have it, not Claude Platform (Claude Console) organizations or those with HIPAA readiness enabled.